**Content or metadata: reading a file from the Claude Files API**

A client that wants what is inside a file stored with the Claude Files API adds `/content` to the file's path and calls GET `/v1/files/{file_id}/content`. One that wants the metadata instead leaves that segment off and calls GET `/v1/files/{file_id}`. The first request is the Download File operation. The second is called Get File Metadata.